`errors: list[APIError] | None = None` declares an optional, nullable field in a Pydantic model, and such a field can be used with Claude structured outputs, the feature that makes a response follow a JSON schema. The type is either a list of `APIError` objects or `None`, and the default is `None`. The Anthropic Python SDK takes the enclosing class as `output_format` in `client.messages.parse()`.

```python
from pydantic import BaseModel


class APIError(BaseModel):
    code: str
    detail: str


class APIResponse(BaseModel):
    status: str
    errors: list[APIError] | None = None
```